Zoom OAuth scope names, as described in the scopes reference of the Zoom plugin for Claude (anthropics/knowledge-work-plugins), follow a pattern. A scope is a permission requested at authorization, and `resource` stands for an area such as `meeting`.

| Pattern | Access | Reach |
|---|---|---|
| `resource:read` | Read-only | Current user |
| `resource:write` | Read and write | Current user |
| `resource:master` | Full, including delete | Current user |
| `resource:read:admin` | Read-only | All account users |
| `resource:write:admin` | Read and write | All account users |
| `resource:master:admin` | Full, including delete | All account users |